**Q: We use Claude Platform on AWS, and a sister team uses Claude Models on Google Cloud (Anthropic managed). Which Anthropic key should each of us generate to call the Compliance API?**

Neither team uses a key for this. On both Claude Platform on AWS and Claude Models on Google Cloud (Anthropic managed), you call the Compliance API with the platform's credentials instead of a key. The advice you may have read about choosing between a Compliance Access Key (`sk-ant-api01-...`) and an Admin API key (`sk-ant-admin01-...`) for `/v1/compliance/*` doesn't describe these two platforms. Each team authenticates with the credentials of the platform that it runs on.